Waiting for an email is the wrong way to learn when a Claude model retires if the workload runs on a cloud platform. The customer should look up the applicable dates directly, whether a partner or Anthropic itself operates the platform. For Anthropic-operated platforms, including Microsoft Foundry and Claude Models on Google Cloud (Anthropic managed), the dates are on the model deprecations page. For Amazon Bedrock and Claude Models on Google Cloud (Google managed), they follow each partner's own schedule.